One line per thread, showing a bracketed label and then a status, takes only a short Python loop in Claude Managed Agents (beta):

```python
for thread in client.beta.sessions.threads.list(session.id):
    agent = thread.agent
    label = agent.type if agent.type == "advisor" else agent.name
    print(f"[{label}] {thread.status}")
```

The output covers child threads and also the primary thread, which has no parent: its `parent_thread_id` reads `None` in Python and `null` in the API. The iteration comes from `client.beta.sessions.threads.list`, called with the session's ID.